Ruth manages the budget for a marketing agency that is billed in US dollars. She agreed to give a copywriter $500 a month, and the draft script in front of her sends the bare number 500.

That draft is wrong in two ways for the Claude API's Approve Spend Limit Increase Request endpoint. The body parameter `amount` is a string holding a non-negative integer, and it is counted in minor units, meaning cents for USD. The correct body for `POST /v1/organizations/spend_limit_increase_requests/{spend_limit_increase_request_id}/approve` is:

```json
{"amount": "50000", "period": "monthly"}
```

With USD billing, this sets a monthly per-user limit of $500.00 for the copywriter who submitted the request. The value is the new limit itself. `period` accepts `"daily"`, `"weekly"` or `"monthly"`, and when it is left out it defaults to the period the member was blocked on.